**Since `credentials.create` starts with `vault.id`, I wrote `credentials.update(vault.id, ...)` too. Same signature, yes? This is Claude Managed Agents in Ruby.**

No, the two vault credential calls take the vault ID differently. In `client.beta.vaults.credentials.create`, the vault ID comes first as a positional argument. In `client.beta.vaults.credentials.update`, the first positional argument is the credential ID, and the vault ID moves to the keyword `vault_id:`. Keep the credential returned by the create call so that its `id` is available for rotation. Below, `initial_auth` and `rotated_auth` stand for your `mcp_oauth` auth hashes.

```ruby
credential = client.beta.vaults.credentials.create(
  vault.id,
  display_name: "Alice's Slack",
  auth: initial_auth
)

client.beta.vaults.credentials.update(
  credential.id,
  vault_id: vault.id,
  auth: rotated_auth
)
```